**The Salesforce MCP server entry for Claude Desktop wants a Client ID. Which value is that, and where does the secret go?**

Use the **Consumer Key**. When a Salesforce admin registers Claude Desktop as an agent in Salesforce's Headless Toolkit App, that agent has a Consumer Key, and the admin copies it. It goes into the **Client ID** field of the entry's OAuth settings in the Enterprise Admin Console, or into `clientId` inside the `oauth` object in managed configuration (MDM or a bootstrap server).

The consumer secret isn't entered anywhere in this entry. Claude Desktop is registered as an agent that runs on each user's local machine, and such an agent doesn't need the secret.